A data engineer named Tobias uses NVDA and asks Claude Code to fix a parsing script. He has two complaints. Comparison tables in the replies come out as a grid of border symbols, and when Claude asks permission to edit a file, he has been approving without really knowing what would change.

Screen reader mode in Claude Code addresses both. With it on, tables in Claude's replies read as `Header: value` sentences rather than a box-character grid. Diffs, the line-by-line view of a proposed code change, read as plain text, with `+` marking added lines and `-` marking removed lines. Tobias can therefore hear the whole proposed change in the file edit approval prompt before he answers it.

Working in PowerShell, he enables the mode for sessions started from that shell:

```powershell
$env:CLAUDE_AX_SCREEN_READER = "1"
```

Adding that line to his shell profile keeps it for future shells.